**Q: Vi-CELL BLU to ASM: what happens to the diameter, circularity, cell type and dilution columns?**

The field classification guide of the instrument-data-to-allotrope skill, in the Bio-Research plugin of anthropics/knowledge-work-plugins, covers all of them in its Allotrope Simple Model (ASM) table for the Vi-CELL BLU cell counter. Average diameter (μm) maps to `average_total_cell_diameter`, Average viable diameter (μm) to `average_live_cell_diameter`, and Average circularity to `average_total_cell_circularity`. Three other entries are marked as data-processing fields: Cell type maps to `cell_type_processing_method`, Dilution to `cell_density_dilution_factor`, and Min/Max Diameter to `minimum/maximum_cell_diameter_setting`. The table is derived from the Benchling allotropy library, whose parser source code the guide treats as authoritative.